**Q: We're on Claude Platform on AWS and were told MCP tunnels aren't offered. I bet that's just because we picked the cloud environment. Would self-hosting unlock them?**

Changing the environment won't help, because the limit is tied to the platform. An MCP tunnel lets Claude Managed Agents (beta) reach a private MCP server, which matters because Anthropic, not your worker, makes the connection to an agent's MCP servers. Tunnels are available only on the Claude API.

On Claude Platform on AWS and on Claude Models on Google Cloud (Anthropic managed), neither a cloud environment nor a self-hosted sandbox has them. On the Claude API they work with either option, but they're in research preview and require an access request.